A retiree managing her own savings is tempted to buy a stock because its ratios beat the industry figures. Before acting, she asks how far such an analysis can be trusted.

The analyzing-financial-statements skill in Anthropic's claude-cookbooks repository states four limitations of its own. It requires accurate financial data, so errors in the statements she supplies undermine the results. Industry benchmarks are general guidelines, which makes beating one weaker evidence than it may seem. Some ratios may not apply to all industries, so a given measure may say little about this particular company. Finally, in the skill's words, "Historical data doesn't guarantee future performance". Each of the four bears on her decision, and the second and fourth speak directly to her reason for buying.